To make experiments reproducible, a developer testing product-title prompts for a thrift-store marketplace spells out every setting in each request, even the ones she doesn't mean to change. Claude Opus 4.7 on Claude API version `2023-06-01` answers this with a 400 error:

```json
{"model": "claude-opus-4-7", "temperature": 1, "top_p": 0.99}
```

Each value is legal alone on Claude Opus 4.7. The pair is the problem: `temperature` and `top_p` can't share a request, even at their defaults. This holds for Claude 4.7 and later models, Claude Mythos Preview, and Claude Opus 4.6, Sonnet 4.6, Opus 4.5 and Haiku 4.5.

She should send one of the two at most. The third sampling parameter, `top_k`, can accompany either one, but only where it's accepted, which is on Claude Opus 4.6, Sonnet 4.6, Opus 4.5 and Haiku 4.5 without thinking.